Each time a listener finishes handling an event in the email-agent demo of anthropics/claude-agent-sdk-demos, it reports whether it acted and why. The yes-or-no answer goes in `executed: boolean` and the explanation in `reason: string`, and neither may be omitted. If the listener did something to the email, such as labeling it, it can name those steps in the optional `actions?: string[]`. The UI State and Components Specification of the demo calls this return shape `ListenerResult`.

```typescript
const result: ListenerResult = {
  executed: true,
  reason: 'Tracked expense',
  actions: ['labeled:Finance']
};
```